**Why does Anthropic retire Claude models, and are they gone for good?**

*I do comparative research and lost access to an older Claude model. Why remove it at all? Were the weights deleted?*

Anthropic currently deprecates and retires models to ensure capacity for new model releases. It acknowledges the costs: users who value a specific model must migrate to new versions, researchers lose access for ongoing and comparative studies, and retirement introduces safety- and model welfare-related risks.

On the weights, Anthropic has committed to long-term preservation of model weights, along with other measures to lessen these impacts. It also hopes to make past models publicly available again at some point. For now, requests to a retired model fail. Details are in Commitments on Model Deprecation and Preservation at https://www.anthropic.com/research/deprecation-commitments.